Two kinds of handoff show up most often when a Claude Platform application runs a frontier model together with a lower-cost one. Sometimes the thing passed along is a difficult judgment that one model sends up to another; that arrangement is the executor with an advisor. Other times the thing passed along is a large quantity of work that one model assigns to cheaper models; that arrangement is the orchestrator with workers. Both aim to have most tokens billed at the lower rate.